**Text editor tool: any caching gotchas?**

*Adding the text editor tool to a Claude API app that uses prompt caching. Anything special to handle?*

Nothing special. The text editor is a standard client tool and has no caching interaction of its own, so only the ordinary rules for tools apply. To cache your tool definitions, place `cache_control: {"type": "ephemeral"}` on the last tool in the `tools` array, which caches everything from the first tool through that breakpoint. Modifying tool definitions invalidates the entire cache (tools, system and messages), and changing `tool_choice` invalidates the messages cache. Those rules hold for tools generally, and the text editor adds none of its own.